A developer at a bicycle rental company has configured an unattended agent to reach a fleet-tracking MCP server without storing a secret. The credential was created without errors, and she wants a quick health check before launch.

She is using workload authorization grants (WAG), a beta feature of Claude Managed Agents available by request, which lets an agent call an MCP server under its own identity through a `wag` credential in a vault. A successful create call proves little about the connection, because creating the credential never contacts the MCP server. The validation endpoint for OAuth credentials won't fill the gap either, since `wag` credentials aren't supported there.

The way to test is to run a session. She references the vault when creating the session, sends a message that needs a fleet-tracking tool, and looks for an `agent.mcp_tool_result` event carrying that tool's output.